A platform engineer at a podcast-editing company manages many Claude workspaces and is tired of clicking through each one to disconnect an old Google Cloud bucket.

The Claude Platform Admin API can detach Enterprise Frontier Safeguards (EFS, in beta) customer-owned storage from a script. With the Python SDK, update each workspace using the `efs-2026-10-01` beta:

```python
client = anthropic.Anthropic()

workspace = client.beta.organization.workspaces.update(
    "wrkspc_01AbCdEfGhJkLmNpQrStUvWx",
    inference_data_privacy={
        "safeguards_storage": {"type": "internal"},
        "human_review": {"type": "enabled"},
    },
    betas=["efs-2026-10-01"],
)

privacy = workspace.inference_data_privacy
if privacy and privacy.safeguards_storage:
    print(f"safeguards_storage: {privacy.safeguards_storage.type}")
```

Setting `safeguards_storage` to `internal` takes the workspace off EFS, and the printed line reads the result from the response. The request enables `human_review` because Anthropic can refuse a detach that leaves Anthropic Human Review off. If `transcripts_storage` also names the bucket, add it with type `internal`.